**Q: Since a Managed Agents vault belongs to a single end user, it's locked to the API key that made it, right?**

No, that's a mistaken reading. A vault in Claude Managed Agents (beta) does gather the credentials associated with one end user, but its scope is the workspace. Vaults and the credentials inside them can be referenced at session creation by any API key that has access to that workspace, whichever key created them.

Suppose a second service in your company holds its own key for the same workspace. That service can start a session referencing Alice's vault too. When you need to revoke access, delete the object itself: remove the individual credential, or delete the whole vault.